Devon runs an MCP server in front of an incident system that throttles him at busy times. Clients check on a hard-coded timer, and he has no way to ask them to slow down or speed up.

The MCP Events extension in SEP-3415 (Final, created 2026-10-05) gives him `nextPollMs`, a field in every `events/poll` response. His server can raise the value to back off when it is rate-limited upstream, and lower it when it sees activity. The value is a recommendation, and it is ignored when the response has `hasMore: true`.

Client authors have a matching safeguard to build. Clients SHOULD apply a configurable floor, 1000 ms by default, so that a misbehaving server cannot induce a tight loop. If Devon's server sent a very small `nextPollMs` by mistake, a client using that default floor would still wait 1000 ms.